A sync job at a property insurance quoting tool pushes every CRM edit to the matching client record at Anthropic, sometimes several times a week. To keep the record count low, it also points small sister agencies, each a separate client, at one shared record.

Both habits conflict with Enterprise Frontier Safeguards (EFS) on Claude Platform. When a platform marks a user profile as EFS eligible, the mark covers that one customer only, so the profile must not be reused for another. Each agency that is a separate customer gets its own user profile.

A customer's user profile also shouldn't change. When a change can't be avoided, the limit is one change in any 30-day period. The team should disconnect the automatic sync and hold necessary edits to that pace.